**Lookup by Slack ID: three outcomes**

A lookup by Slack ID in the Claude Tag API (beta, Claude Enterprise organizations only) is a List Slack Workspaces request with `slack_workspace_id`, or a List Slack Channels request with that parameter and `slack_channel_id`. It ends in one of three ways:

* **One item:** Claude Tag holds a settings record, so the channel or workspace is set up.
* **No items:** Nothing is set up under those IDs, although a channel shared with a whole Enterprise Grid might be stored under the Grid's ID.
* **`404`:** The workspace isn't yours, or it's a Grid workspace that isn't set up.